**`ui.key` time limit in Claude Code mods**

`ui.key` is an event that Claude Code mods, which are plugins with a hooks module, can handle on Claude Code v2.1.333 or later. For one key press, all `ui.key` hooks share 50 milliseconds of combined execution time. Unlike the general per-hook limit, which leaves out most mods API calls, this budget includes them. Claude Code skips a hook that exceeds a time limit, so slow API calls don't fit in a `ui.key` hook.